A freelance web developer, Lucía, lets Claude Code run shell commands in its sandbox. She has begun writing a list of folders to block by hand, starting with her SSH keys and AWS credentials, and wonders how many more she must add.

Claude Code already covers common credential locations such as `~/.ssh` and `~/.aws` through `sandbox.credentials.preset`. This string setting decides whether sandboxed commands may read those places, and its default, `"standard"`, hides them. It needs Claude Code v2.1.341 or later and belongs in user or managed settings. To state it explicitly in `~/.claude/settings.json`:

```json
{
  "sandbox": {
    "credentials": {
      "preset": "standard"
    }
  }
}
```

Two exceptions matter to her. A `filesystem.allowRead` entry can open one of the hidden locations again. Some Claude Desktop sessions also leave the locations readable even when `"standard"` is set.